Section 10.1.1.1, Consent/assent and Other Informational Documents Provided to Participants, is part of the NIH/FDA clinical protocol template in the anthropics/healthcare clinical-trial-protocol skill. It should demonstrate that the consent form contains all required regulatory elements, and it lists every consent and/or assent document and material submitted with the protocol: forms, printed or web-based materials, phone scripts and any other related material. If needed, special documents or materials are described as well, such as Braille, another language or audio recording.